The tools programmer at a game studio keeps her asset scripts, internal packages and project files on the studio's own servers. She would like an agent to run code next to those files instead of somewhere she has to copy them.

A self-hosted sandbox for Claude Managed Agents does this. Announced by Anthropic in public beta on May 19, 2026, it lets a Claude Managed Agent execute tools in one of two places: on infrastructure the customer controls, or with a managed sandbox provider. The sandbox is the environment where tool execution happens. In either arrangement, code execution, sensitive files, packages, services and data stay within the enterprise perimeter, under the customer's security and runtime controls. For the studio, that means pointing tool execution at its own configured environment, where the scripts and packages already live.